Clicks land too high and too far left in a radio station's playout software, where Claude arranges the evening schedule. The studio display is 2560x1440, and the developer's code shrinks every capture to 1280x720 but clicks at whatever position comes back.

In the beta computer toolset of the Anthropic Python and TypeScript SDKs, Claude's points are pixels in the returned screenshots, passed along unchanged. When screenshot and display sizes differ, the driver (the `BetaAbstractComputerToolset20260801` subclass) must convert both ways. Incoming points go from screenshot pixels to display pixels, so `[640, 360]` becomes `(1280, 720)` on this screen. The position that `cursor_position` reports goes from display pixels back to screenshot pixels. Two more rules apply: hold the screenshot size fixed for the entire session, and match the display's aspect ratio, as 1280x720 does for 2560x1440.